Darwin is the name the auxi plugin's listing gives to what Claude uses when drafting new slides in PowerPoint. With auxi, a plugin in the Claude marketplace, Claude can review the storyline of a deck and draft new slides with Darwin, working directly in the presentation that is open through the auxi add-in.